**Planning guide: one day to inspect a harness before moving to Opus 5.5**

Opus 5.5 on the Claude API has preserved thinking, under which earlier reasoning stays valid only if the harness leaves `system`, the set of `tools` and already-sent messages unchanged. With limited time, the work divides into what can be skipped and what cannot.

**Can be skipped: the scan.**

```text
python3 shared/preserved-thinking-migration/prefix_diff.py --scan path/to/repo
```

The output is a set of `file:line` leads sorted by cause, such as URL re-signing, media caps, trimmed tool results, a rebuilt opening message, tool lists mutated after session start and slices of the messages array. Because these are regex matches, budget time to confirm each with the pair diff of consecutive requests or with the API's response.

**Cannot be skipped: reading the code.** Whatever the scan shows, go through nine areas by hand:

1. prompt assembly
2. tool declaration
3. history management
4. injection
5. modes
6. tools listed in the prompt
7. persistence and resume
8. thinking handling
9. sessions

**Two examples of what the reading looks like.** For persistence and resume, open the function that loads a saved conversation. If it returns the stored wire JSON, the replay uses what was sent. If it constructs messages from ORM or database objects, treat it as a candidate edit and confirm it with a diff.

For modes, find the code that runs on entering plan or read-only mode. Assigning a different list to `tools` at that point is an edit. The append-only alternative withdraws tools with `tool_removal` and re-offers them with `tool_addition`.

Record each confirmed edit with its cause, its site in the code, the traffic class it is on, and whether it is deliberate or accidental.